The `pricing` block is an optional section of `gateway.yaml`, the single file that configures a Claude apps gateway. It tells the gateway's spend meter what to charge in place of USD list price. With it set, spend caps and the `/effective` admin endpoint reflect an organization's contracted rates. The metered amounts stay in USD, and they remain an estimate. The block needs Claude Code v2.1.227 or later on the gateway server, plus an `admin:` block or, from v2.1.268, a `managed:` block with at least one policy.